A graduating student in a criminal defense clinic has never written a transfer note and wants to know what a complete one covers before his last week.

The per-case memo template in the `/semester-handoff` skill, part of Anthropic's legal-clinic plugin in the anthropics/claude-for-legal repository, gives a fixed layout. Its header lists case ID, practice area, outgoing student, incoming student, supervising attorney and client. Nine sections follow:

```markdown
## Where we are
## Pending deadlines
## What's been done
## What's open
## Client relationship
## Documents drafted / filed
## Communications history summary
## Professor's flags for incoming student
## First-week priorities for incoming student
```

The memo ends with three lines: who prepared it (the outgoing student), the date as YYYY-MM-DD, and who reviewed it. That last line names the supervising attorney if the clinic's supervision model makes review applicable.